A school's timetable assistant converts teachers' emailed availability into schedule entries, and the developer tracks spending against a tight term budget. His spreadsheet counts only the calls that returned a usable entry, on the assumption that a failed call is free.

That assumption isn't safe. Structured outputs on the Claude API make responses follow the schema sent in `output_config.format`, but in rare cases Claude isn't able to match it, and such a request might still be billed.

The spreadsheet should treat every request as a possible charge, including the uncommon ones that produce nothing usable. Any automatic retry deserves a cap for the same reason. To spot these cases, the assistant checks the stop reason before parsing: on models later than Claude 5.5, such as `claude-opus-5-6`, a stop reason can tell when a response doesn't match the schema.